**Worked example: four weak clauses against Anthropic's DPA checklist**

Suppose an in-house lawyer acting for a controller receives a processor's draft Data Processing Agreement (DPA) and compares it with the checklist in the compliance-check skill, from the legal plugin in Anthropic's knowledge-work-plugins repository. The draft shows four problems that the skill lists as common.

**Sub-processors are authorized in blanket form, with no notice.** The skill rates this as a loss of control over the processing chain. The lawyer asks for notification with a right to object, then confirms that authorization (general or specific) is in writing, that a written agreement binds sub-processors to the same obligations, and that the processor stays liable for their performance.

**Audits are available only through third-party reports.** The listed risk, as with no audit rights at all, is that compliance cannot be verified. The checklist looks for a right to conduct audits and inspections or to accept third-party reports, and its standard position is SOC 2 Type II plus a right to audit upon cause.

**No deletion deadline appears.** Data could be retained indefinitely. The requested fix is deletion within 30-90 days of termination. The clause should let the controller choose deletion or return of all personal data, and existing copies should be deleted unless legal retention is required.

**The draft relies on outdated standard contractual clauses (SCCs).** The skill treats these as an invalid transfer mechanism and requires the current EU SCCs, the June 2021 version, with the correct module (C2P, C2C, P2P or P2C). An adequacy decision, binding corporate rules (BCRs) or another valid mechanism would also satisfy the mechanism check.

These are the skill's standard positions, and it does not provide legal advice.